A brewery's IT lead has signed off on removing one junk claude.ai conversation that a kiosk demo produced, and the on-call developer wants a single terminal command. The brewery uses Claude Enterprise, so the Delete chat endpoint of the Claude Compliance API applies:

```bash
curl --fail-with-body -sS -X DELETE \
  "https://api.anthropic.com/v1/compliance/apps/chats/claude_chat_01H5CWunD7RpVJ5bHa8RCkja" \
  -H "x-api-key: $ANTHROPIC_COMPLIANCE_ACCESS_KEY" \
  -H "anthropic-version: 2026-10-21"
```

Success produces this body:

```json
{
  "id": "claude_chat_01H5CWunD7RpVJ5bHa8RCkja",
  "type": "claude_chat_deleted"
}
```

The chat ID goes in the URL, and `x-api-key` holds a Compliance Access Key that was granted `delete:compliance_user_data`, separately from the read scope, when it was created. The command permanently erases the chat, every message in it and any attached files, and it cannot be undone. Explicit authorization, like the lead's sign-off, should be in hand before anyone runs it.